Oliver's draft goal for Claude Enterprise says only "drive adoption," and he wants a model of something sharper. The Claude Academy course "Deploying Claude Enterprise with Confidence" supplies one through Pluto, a fictional company with five business units: Retail, B2B, Payments & Trust, Platform and Ops. Payments & Trust operates under financial regulation. Pluto's rollout objective is for all five units to use Claude in daily work by the end of the quarter, measured as weekly active usage in each unit, without a single security escalation from Payments & Trust. The first half is the ambition and the second is the constraint that must hold. When a choice would speed adoption but risks that escalation, Pluto takes the slower path. Oliver can copy the shape: one measurable ambition plus his own company's constraint.